When Claude's text reply is cut short during a tool loop

A text reply that ends before it is complete can look like something the loop should repair. In the Claude API's Python SDK, the beta tool runner gives it no such role: the cut-off text is the result, delivered as the final message. This differs from unparseable tool input, which raises `ValueError` during streaming and calls for a new runner. Under `client.beta.messages.tool_runner(...)` with `stream=True`, the truncated answer is what `get_final_message()` returns for that turn.